# Where tools run and where secrets live in Claude Managed Agents

Two resources in Claude Managed Agents answer separate questions. The environment determines where an agent's tools execute, and the vault holds the credentials that those tools need.

An environment's `config.type` takes one of two values. With `"cloud"`, the container runs on Anthropic's infrastructure. With `"self_hosted"`, tool execution moves to infrastructure that you operate. The agent loop itself runs on Anthropic's orchestration layer.

Credentials stay out of the agent's configuration. Each entry in the agent's `mcp_servers` array declares `{type, name, url}` and carries no authentication. You store the credential in a vault with `client.beta.vaults.credentials.create`, then attach the vault to a session through `vault_ids`. For OAuth, Anthropic refreshes tokens automatically from the stored refresh token.

Vaults are not limited to MCP servers. A command-line tool, an SDK or a direct API call made from the sandbox can use an `environment_variable` credential. The real value is substituted at egress, when the request leaves, so code in the sandbox sees only a placeholder. That protection has a limit: if a service sends the secret back, the sandbox can see it.

Because these pieces are configured separately, one can be forgotten. A session given a clear task but lacking a tool, credential, data mount or context finds the gap partway through the run, then flails and gives up. Three checks before creating the session prevent this. Every action in the task should map to a configured tool or MCP server. Every MCP server should have a vault credential. Every file or host that the task mentions should be mounted or reachable.